An immunologist drafting a follow-up study keeps asking Claude to "make this bigger" and is unsure what she means by it. The Claude Academy course AI Fluency for Scientists (beta) gives her three specific directions to request. Altitude asks what outcome the work is really for and what going after that outcome directly would look like. Depth asks for the most thorough version, done as the best person in the world would do it. Range asks which methods from other fields would change what is possible. She can request one version of her study for each direction, so that she has a proposal aimed at the larger outcome, a more thorough one, and one that borrows outside methods.